**Before I add the Twilio plugin to Claude, do I need to log in to something first? And will it start sending texts or placing calls when I ask it questions?**

The answer to both is no. The Twilio plugin's listing on the Claude marketplace states: "No sign-in needed, and it only reads documentation." You can use it without signing in, and its access is limited to reading. If you ask how to send an SMS or make a call, the listing says Claude finds the right Twilio API, parameters and code samples for that task. The plugin itself doesn't send the message or place the call, since all it does is read documentation.